**Q: A competitor just launched a product with a name close to ours, and I was hoping to get a yes or no before lunch. The infringement triage in Anthropic's claude-for-legal ip-legal plugin will tell me whether they're infringing, won't it?**

It won't. The infringement-triage skill states that it never concludes infringement or non-infringement, and it calls this its loudest guardrail. The entry on its list of exclusions reads: "Conclude infringement or non-infringement. Ever. The loudest guardrail."

What the skill has Claude produce instead is a flag list with direction: which factors cut toward the senior party, which cut toward the accused, and which are mixed. Reaching a conclusion is left to an attorney's judgment on the facts, the scope of the right, the jurisdiction and the defenses.